Missing or misordered headers explain several build failures with the Zoom Meeting SDK for Windows. Including `zoom_sdk_raw_data_def.h` fixes an error about `YUVRawDataI420`. Placing `meeting_audio_interface.h` ahead of `meeting_participants_ctrl_interface.h` fixes one about `AudioType`, and putting `<cstdint>` after `<windows.h>` fixes one about `uint32_t`:

```cpp
#include <windows.h>
#include <cstdint>
```

An abstract class error has a different remedy, which is to implement ALL virtual methods. These four fixes come from the "If You See X, Do Y" quick reference of the Zoom plugin in anthropics/knowledge-work-plugins.